**`usage.fallback_credit` on `AgentOutput`**

`fallback_credit` is an optional member of the `usage` object on the `"completed"` variant of `AgentOutput`, the result of the `Agent` subagent tool in the TypeScript Agent SDK. Its declared type is `unknown`. The field requires TypeScript SDK v0.3.285 or later, and that release bundles Claude Code v2.1.285.

```typescript
fallback_credit?: unknown;
```